**Q: I've been summing `list_amount` from the cost endpoint to get what we owe for our Linked billing app, and the total looks too high. What am I misreading?**

You're summing list prices, which ignore who paid. On the cost endpoint of the Usage and Cost Analytics API, `list_amount` is a request's list price whether you or your linked customer was billed, so customer-paid requests inflate that total.

The field that depends on the payer is `amount`. For a request you pay for, it's your cost, measured like **Your spend** in the Claude Console, which is your cost before Anthropic applies any credits. For a request the customer pays for, it's 0. Sum `amount` to get your own cost. Linked billing belongs to Claude Platform OAuth, a Beta Service.